`FORMS.md` is a form-filling guide bundled with the custom `pdf-processing` Agent Skill, and Claude opens it only if the work calls for it. With a model that supports Skills, such as `claude-opus-5-5`, a text-extraction request leaves that file unread. A request to fill out a PDF form with the `pdf` Skill goes one step further, because Claude follows the reference in the main file to that Skill's forms file:

```bash
cat /mnt/skills/pdf/SKILL.md
cat /mnt/skills/pdf/forms.md
```